Tomás, a data analyst, keeps a reference spreadsheet export in a folder next to his project. Claude Code needs to look at it once for today's report. He is happy to approve that, but he wants to be consulted again if Claude reaches for other files beyond the project later.

In auto mode, one of Claude Code's permission modes, a prompt appears before a read outside the working directories. Claude Code 2.1.284 (September 28, 2026) added an answer to that prompt labeled "Yes, but ask again next time". Choosing it allows that single read and keeps the prompt in place for later reads outside the working directories. When the question about the export comes up, Tomás picks that answer, Claude reads the file, and the next such read brings the question back.